While a background test run is in progress, a Claude async tool loop keeps sending requests to the Messages API, and any of them can fail during a short overload. An SDK client left at its default retries 2 times, and after that the failure could end the loop with the tool call still running. Anthropic's Python example guards against this by allowing up to 10 retries, set through the client's `max_retries` argument.

```python
client = anthropic.Anthropic(max_retries=10)
```